**Writing the mapping from model ID to provider ID**

Wen, a cloud engineer at an insurance software firm, has three Amazon Bedrock application inference profiles ready: one for Opus 4.7, one for Opus 4.6 and one for Sonnet 4.6. She wants Claude Code to use the right profile for each model and needs to know where the pairing goes and what it looks like.

The pairing belongs in Claude Code's `modelOverrides` setting, placed in a settings file. It is a JSON object in which every key is an Anthropic model ID and every value is the ID that Claude Code sends to the provider:

```json
{
  "modelOverrides": {
    "claude-opus-4-7": "arn:aws:bedrock:us-east-2:123456789012:application-inference-profile/opus-prod",
    "claude-opus-4-6": "arn:aws:bedrock:us-east-2:123456789012:application-inference-profile/opus-46-prod",
    "claude-sonnet-4-6": "arn:aws:bedrock:us-east-2:123456789012:application-inference-profile/sonnet-prod"
  }
}
```

Wen replaces the sample ARNs with her own and leaves the keys as Anthropic model IDs.